# Troubleshooting: The Claude API Bill Is Higher Than Expected

**Symptom.** An app built on Claude produces good output, but the API bill is a surprise.

**Cause to check.** The app may default to the smartest model for all of its requests. Model choice drives cost as well as quality, and simple tasks can end up on a tier they don't need.

**Look at the token counts.** In Python, the response from a `client.messages.create` call has a `usage` field. Printing `response.usage` shows the input and output tokens for that request, and those counts are the basis of the bill.

**Check whether the extra capability is used.** Consider a prompt that asks for a two-sentence definition. Claude Opus 5 gives the most polished text and takes the longest, yet the polish is wasted on so small a task. Claude Sonnet 5 tightens the writing somewhat. Claude Haiku 4.5 often responds in under a second, and its answer is very competent.

**Fix.** Re-select the model by running representative example inputs up the tiers:

1. Start with Claude Haiku, and stop there if the quality holds.
2. Move to Claude Sonnet if Haiku's quality is not good enough.
3. Use Claude Opus only when the task needs it.

**Mistake to avoid.** Switching everything to the cheapest model without testing creates the opposite problem, because the output might not hold up. Score the results against what good output means for your use case before changing the `model` value.